Everything looks ready at a construction-estimating platform: the AWS account is opted in, its retention mode is `none`, and test calls to Claude succeed. The release engineer has a routing change and an in-app banner queued, and asks which can ship first.

Neither ships yet. The final step of offering zero data retention (ZDR) to end customers on Amazon Bedrock begins with asking your Anthropic account team to confirm that ZDR is on. After that confirmation, move the traffic of eligible end customers to the AWS account, and include each one's user profile ID in the request body. Don't tell end customers that ZDR applies before that, so the banner goes last.

On Amazon Bedrock, ZDR applies to a whole AWS account. End customers who aren't eligible, and the company's own usage, belong in another account that isn't opted in.